A log from a Slack channel setup in the Claude Tag API (beta, Claude Enterprise organizations only) might show "the channel changed while this request ran". Another run might show "the place was removed while this request ran; read it again and retry", where the place is a channel or workspace. A third possibility is "the settings changed while this request ran; read them again and retry". All three messages belong to the same `409` error code, `slack_channel_set_up_settings_conflict`.